**Elicitation modes in the Model Context Protocol, as proposed in SEP-1036**

In the Model Context Protocol (MCP), elicitation is the client capability that lets a server obtain input from the user. SEP-1036, titled "URL Mode Elicitation for secure out-of-band interactions", extended it. Nate Barbettini and Wils Dawson wrote this Standards Track proposal, which was created on 2025-07-22 and has reached Final status.

The proposal divides elicitation into two modes.

*Form mode* is in-band. The server requests structured data from the user and may supply a JSON schema to validate the response. This capability already existed, and SEP-1036 gave it a name.

*URL mode* is out-of-band and is the new addition. The server directs the user to a trusted external URL, which the user opens in a browser. The interaction takes place there and bypasses the MCP client.

The difference lies in the path that the data takes. A form answer passes through the MCP client, while information entered at the external URL does not. For that reason URL mode can serve cases that form mode cannot: gathering sensitive credentials, running OAuth flows for external (third-party) authorization, and handling payments. In each of these the sensitive data is never exposed to the MCP client, so security boundaries hold while the server still integrates with third-party services.

Final status affects how the proposal should be read. SEP-1036 is preserved as a historical record of the design as it was accepted, and protocol changes made after finalization do not appear in it. An implementer who needs authoritative requirements should take them from the current MCP specification and its changelog.